Staring at a setup form, a revenue operations analyst named Joy notices that the labels don't match what her Salesforce admin sent. He gave her a "Consumer Key" and a "Consumer Secret," while the form asks for a client ID, a client secret, and a token address.

The names differ, but the mapping in the Claude Tag Salesforce connect form is direct:

| Form field | What to enter |
| :- | :- |
| Client ID | The Salesforce app's Consumer Key |
| Client secret | The Salesforce app's Consumer Secret |
| Token URL | The org's token endpoint, such as `https://yourcompany.my.salesforce.com/services/oauth2/token` |

Joy puts her own org's My Domain host in place of `yourcompany.my.salesforce.com`. She reaches the form through **Organization settings > Claude Tag > Claude's connectors** by clicking **Add** and choosing **Salesforce**.